**Q: I came across something called "Zapier for Real Estate." What is it, and who is it meant for?**

Zapier for Real Estate is a plugin listed in the Claude marketplace on claude.com. Its listing names three audiences: real estate agents, teams and brokerages. That range covers an individual agent as well as a larger organization. The plugin deals with real estate leads and deals in Follow Up Boss, kvCORE and Lofty. The tasks its listing describes include updating contacts, adding notes and tasks, texting new leads, ranking who to call first and posting new listings. The work can be done once from a chat or set up as an automation.